**Adjusting a privacy profile with `/privacy-legal:customize`**

The privacy-legal plugin in Anthropic's GitHub repository anthropics/claude-for-legal works from a practice profile, a record of a privacy team's positions and house style. A setup step called the cold-start interview builds that profile. The plugin's `customize` skill exists for later adjustments: a user can change one thing without repeating the whole interview and without editing YAML by hand. It is run as `/privacy-legal:customize`, and its argument is either a section name or a description of the change the user wants.

The skill is meant to apply when a user says "change my [thing]", "update my profile", "edit my playbook" or "customize". The adjustments it names are risk posture, escalation contacts, the playbook for data processing agreements (DPAs), privacy policy commitments, the house style for privacy impact assessments (PIAs), the process for data subject access requests (DSARs) and matter workspace paths.

Before anything else, the skill tells Claude to read two files:

```
~/.claude/plugins/config/claude-for-legal/privacy-legal/CLAUDE.md
~/.claude/plugins/config/claude-for-legal/company-profile.md
```

The first is the plugin's own config, and the second is a shared file one level up. When the plugin config is missing, or still holds `[PLACEHOLDER]` values, Claude is told to send the user to `/privacy-legal:cold-start-interview` first, since customize adjusts a profile that already exists.

Each edit then follows a fixed order in the skill's instructions. Claude is to display the current value, ask for its replacement, describe what changes downstream, get confirmation and only then write to the config. The skill also limits Claude to one change at a time and tells it not to ask the whole interview again.